**An array alone doesn't split a custom system prompt**

Passing a custom `systemPrompt` as an array in the TypeScript Claude Agent SDK produces either one block or two. An array of plain strings collapses into a single block, equivalent to a one-string prompt, so a change to per-request text still changes everything. Two blocks result only when the array contains the `SYSTEM_PROMPT_DYNAMIC_BOUNDARY` marker. Adding extra markers doesn't create more blocks: the earliest one decides where the static part ends, and every later one is dropped.